**Code review: the wrong block shapes for Files API references**

A pull request for a sales dashboard built Claude Messages API content blocks in Python for two files already uploaded to the Claude Files API. One was a CSV dataset meant for analysis, and the other was a PNG screenshot. The variables hold the `id` values returned by the uploads.

```python
# Submitted version: neither block has the right form for its purpose
blocks = [
    {"type": "document", "source": {"type": "file", "file_id": dataset_file_id}},
    {"type": "image", "file_id": screenshot_file_id},
]
```

**Comment 1, on the dataset.** The ticket asks for totals and a chart. A `document` block is for PDFs and plain text that are read as text. To analyze a dataset, send it to the code execution tool using a `container_upload` block. When you change the type, also drop the `source` wrapper: `container_upload` keeps `file_id` at the top level, which sets it apart from `document` and `image` blocks.

**Comment 2, on the screenshot.** The block type is right, since `image/png` is one of the four image types that use an `image` block, along with `image/jpeg`, `image/gif` and `image/webp`. The shape is wrong. An `image` block needs a `source` object containing `"type": "file"` and the `file_id`.

```python
# Revised version
blocks = [
    {"type": "container_upload", "file_id": dataset_file_id},
    {"type": "image", "source": {"type": "file", "file_id": screenshot_file_id}},
]
```

The reviewer suggested a helper that chooses by file type: `document` for `application/pdf` and `text/plain`, `image` for the four image types, and `container_upload` for datasets and other files.